**Q: I keep hearing about MCP and I'd like a guided way to learn it. I'm already taking the Vertex AI course on Claude Academy. Do I get it there, and what would I learn?**

You do. MCP stands for Model Context Protocol, and the Claude Academy course "Claude with Google Cloud's Vertex AI" has a module with that name. After introducing MCP, it covers MCP clients, project setup, defining tools with MCP, the server inspector and implementing a client. It continues with defining resources, accessing resources, defining prompts and using prompts in the client. The module ends with an MCP review and a 5-minute quiz, which is the seventh of the course's nine quizzes.